**Any member of our Claude workspace can open the connector dashboard, right? And where is it?**

Not every member can. Claude's connector dashboard, which shows how a connector published in the directory performs across Claude products, requires Admin or Owner access on a Team or Enterprise plan. On Enterprise there is another route: Enterprise Owners can delegate access with a custom role. An engineer who maintains the connector but is neither an Admin nor an Owner could get in that way. As for location, the dashboard is on the Submissions page. Anthropic announced it on June 8, 2026, as a public beta.